`computer_toolset_20260801` is the replacement for `computer_20250124` on Claude Haiku 5.5. The older computer tool returns an error with this model, a breaking change from Claude Haiku 4.5, so requests that name it have to be updated. Amazon Bedrock offers a second choice: there, `computer_20251124` also works with Claude Haiku 5.5. Outside that Bedrock exception, the stated replacement is `computer_toolset_20260801`.